**Is `session.status_idle` a guarantee that a Claude Managed Agents session's outputs are listable? I've been coding as if it were.**

No. That event tells you the session has gone idle, but indexing of its output files trails behind by about 1 to 3 seconds, and `files.list` can come back empty until it catches up. Repeat an empty listing once or twice. In the Python SDK, where files sit under the beta namespace:

```python
import time

for attempt in range(3):  # first call plus two retries
    files = client.beta.files.list(
        scope_id=session.id,
        betas=["managed-agents-2026-04-01"],
    )
    if files.data or attempt == 2:
        break
    time.sleep(2)
```

The two-second pause is only an example value inside the expected lag. The files you are waiting for are those the agent saved in `/mnt/session/outputs/`.